**I already saw one funnel number dip on the dashboard. Shouldn't I just tell Claude to explain that metric? "Find the anomaly" seems vaguer.**

The number you spotted first isn't necessarily the step that moved. When a metrics prompt in Claude Cowork opens with "find the anomaly", Claude scans the whole funnel for the step that actually changed. Naming your metric up front risks anchoring the analysis on whatever you happened to notice. A good opening is "Find the anomaly in this week's activation funnel." That line still sets the scope, namely which funnel and which week, while leaving Claude to locate the step. The rest of the prompt can then ask Claude to segment to the driver and write the narrative.